**Files API namespaces in the Anthropic SDKs**

`client.files` is the stable namespace of the Files API in the Python, TypeScript and Ruby SDKs. It handles ordinary file work such as uploading, listing and deleting. A second namespace, `client.beta.files`, carries the Files features that are in beta. Each SDK language spells the pair in its own way:

| SDK | Stable | Beta |
| --- | --- | --- |
| Python, TypeScript, Ruby | `client.files` | `client.beta.files` |
| C#, Go | `client.Files` | `client.Beta.Files` |
| Java, Rust | `client.files()` | `client.beta().files()` |
| PHP | `$client->files` | `$client->beta->files` |